**The `Agents` keybinding context in Claude Code**

`Agents` is the keybinding context for Claude Code's agent view, the screen that `claude agents` opens. It requires v2.1.257 or later. Among its actions, `agents:switchView` (default Ctrl+S) switches how sessions are grouped, alternating between state and directory, and `agents:togglePin` (default Ctrl+T) pins or unpins the selected session. A block like this one in `~/.claude/keybindings.json` writes out those two defaults:

```json
{
  "bindings": [
    {
      "context": "Agents",
      "bindings": {
        "ctrl+s": "agents:switchView",
        "ctrl+t": "agents:togglePin"
      }
    }
  ]
}
```